A founder pricing a puzzle-hint feature for a mobile game budgeted only for the prompt and the visible reply. She uses Claude Opus 5.5 on the Claude API with thinking, its reasoning before the answer, so the estimate omitted the biggest item.

Claude Opus 5.5 costs $4 per million input tokens and $20 per million output tokens, in USD, and thinking is billed as output. Suppose one request looks like this:

| Part | Tokens | Billed as | Cost in USD |
| --- | --- | --- | --- |
| Prompt | 2,000 | Input | $0.008 |
| Thinking | 3,000 | Output | $0.06 |
| Answer | 500 | Output | $0.01 |

Thinking is the largest part of this bill. Follow-up questions need budgeting too: on the next turn, those 3,000 thinking tokens come back as input, together with the prompt and the answer.